**The before-and-after comparison in the claude-code-monitoring-guide sample report only looks at commit counts, doesn't it?**

It covers more than that. The sample Claude Code Productivity Report compares "Before Claude" and "After Claude" on five measures. Average feature implementation time appears in its own chart, 4.2 days before and 3.1 after, with no percentage given. The other four each carry a percentage change: commits per week go from 8.2 to 9.6 (+17.1%), review cycles from 2.4 to 2.1 (-12.5%), merge time from 7.5 to 6.3 hours (-16.0%), and pull request size from 165 to 145 lines of code (-12.1%). These are sample data that demonstrate the report format, not findings from a study.